**Do I have to clean up the threads that advisor consultations leave behind? And who picked the name `anthropic.advisor`?**

The platform handles both. Each time the primary thread of a Claude Managed Agents (beta) session consults its advisor, the model configured for mid-turn guidance, the platform spawns a thread named `anthropic.advisor`. That thread terminates itself once the consultation is done, so you do not have to end it. The name comes with one restriction: an enabled advisor reserves it. If you enable an advisor and also list an agent literally named `anthropic.advisor`, the request fails with a 400. Give any agent of your own a different name when the advisor is on.